# Two Ways Zoom Webhooks Are Verified: A Comparison

The partner-built Zoom plugin in the anthropics/knowledge-work-plugins GitHub repository is a Claude plugin for planning, building and debugging Zoom integrations. Its webhook verification reference says that Zoom provides two verification mechanisms. URL validation verifies your endpoint during setup, and request signature verification verifies each webhook request. Both use an HMAC-SHA256, a hash keyed with the webhook secret token and written in hex, but they differ in timing, input and what happens to the result.

| | URL validation | Request signature |
|---|---|---|
| When it happens | When the webhook endpoint is configured | On each webhook request |
| What it verifies | Your endpoint | That the request is from Zoom |
| What Zoom sends | A JSON body with `"event": "endpoint.url_validation"` and a `payload` holding a `plainToken` string | The headers `x-zm-signature` and `x-zm-request-timestamp` |
| What gets hashed | `payload.plainToken` | The message `v0:${timestamp}:${body}` |
| What you do with the hash | Return it as `encryptedToken`, next to the original `plainToken`, in a JSON response | Prefix it with `v0=` and compare it to `x-zm-signature` |

The hash travels differently in the two cases. During URL validation, your endpoint calculates the value and sends it back to Zoom in its response. During signature verification, the signature arrives in a header, and your server calculates the expected value itself and compares the two.

Of the two headers, `x-zm-signature` carries the request signature and `x-zm-request-timestamp` carries the request timestamp. The timestamp fills the middle slot of the signed message, between the `v0` prefix and the request body, with colons as separators.